**Q: I assumed the Claude Messages API always tells you when it discards a replayed thinking block. My responses show nothing, so I'm fine, right?**

Not necessarily. On preserved-thinking models such as Claude Fable 5.2, a replayed `thinking` block can be dropped when the conversation before it has changed. The contractual report of those drops is `input_transformations`, a top-level field in the response body that sits beside `usage`. It is a beta feature, and you only receive it when the request carries this header:

```http
anthropic-beta: thinking-binding-controls-2026-08-01
```

With the header, the field is present on every response from a thinking-capable model. Without it, the field is absent and drops happen silently, so an ordinary-looking response proves nothing about whether reasoning was kept.